**`synthetic_marker` records around a compacted history**

A `synthetic_marker` message, one the endpoint itself generates, is inserted into a Claude Enterprise Compliance API local session transcript where the client rewrote or compacted its history mid-session, for example after context compaction. The client's new content follows it. One condition changes that: the organization has a finite retention period and the new content includes assistant messages. The new content is then withheld up to and including its last assistant message, and a second marker says so. Only the user messages after that point are shown, followed by the rest of the session.